**How Programmatic Tool Calling divides the work**

Programmatic Tool Calling (PTC) is a capability of the Claude API in which Claude writes code that calls tools and processes what they return, all inside the code execution environment. In traditional tool calling, each tool invocation makes a round trip through the model, and the raw result lands in the model's context window. PTC moves that traffic into code. Its two main strengths are much lower context consumption on large datasets full of metadata, and better handling of workflows where one step depends on another.

The Claude Cookbook's PTC tutorial, published November 24, 2025 and run in Python with claude-sonnet-4-6, showed three mechanisms on a mock team expense API.

*Context preservation.* This was the primary benefit in the example. The code that claude-sonnet-4-6 wrote fetched hundreds of expense line items, parsed the JSON, filtered records by status, totaled amounts by category and checked the totals against budget limits. The raw expense records and their metadata never passed through the model's context window.

*Orchestration of dependent steps.* Because the workflow lives in a program, tool calls can run in a loop, and the program keeps state from one call to the next. Work that would otherwise take many sequential API round trips is done in fewer calls.

*Computation in code.* Adding up dozens of expenses is a job for Python. Handing the arithmetic and aggregation to code spared the model from tracking the figures mentally and made the totals precise. It also meant that fields with no bearing on the question, such as receipt URLs and merchant locations, stayed out of the context altogether.